**Q: I just installed the oncall-kit plugin. Can I tell Claude to run the whole setup in one message and switch everything on?**

No. The `oncall-setup` skill in Anthropic's oncall-kit repository splits setup into five gated phases, meaning each one ends at a point where Claude stops for the human. Its instructions tell Claude never to run more than one phase per turn and never to activate anything before Phase 4 sign-off. You are using it at the right moment, though. The skill is meant for a user who has just installed the oncall-kit plugin, or who asks to "set up on-call", "bootstrap the on-call kit" or "onboard this channel".